For event handling, async tools in Claude Managed Agents (beta, select models) alter sequence and leave types alone. A tool call that runs produces the event types it would produce in any other session. The agent keeps working while the call is in progress, though, so events from that other work can show up after the call and before its result.